**My logs are full of `file_`, `sesn_` and `sesrsc_` strings from Claude Managed Agents and I've lost track. Which one goes where?**

Each prefix marks a different kind of object in Claude Managed Agents (beta):

- **File IDs**, such as `file_abc123`, go in a resource's `file_id` field when you mount a file, and they are what you pass to download one.
- **Session IDs**, such as `sesn_abc123`, go in the `scope_id` filter when you list the files of one session. That filter requires the `managed-agents-2026-04-01` beta header.
- **Resource IDs**, such as `sesrsc_01ABC...`, come back when a resource is added to a session or listed, and you use them to delete a file from the session.

The easiest pair to confuse is the first and the last: removing a mounted file takes the resource ID.